**For Claude Code on Google Cloud in GitLab CI, I pasted my workload identity provider starting with `//iam.googleapis.com/`. Is that the right format? And what else do I define?**

Remove that prefix. In Claude Code GitLab CI/CD (beta) on Google Cloud's Agent Platform, `GCP_WORKLOAD_IDENTITY_PROVIDER` holds the provider resource name without `//iam.googleapis.com/`, like this:

```text
projects/123456789/locations/global/workloadIdentityPools/my-pool/providers/my-provider
```

Two more GitLab CI/CD variables go with it. `GCP_SERVICE_ACCOUNT` is the email of the service account that the job impersonates, and `GCP_PROJECT_ID` is your Google Cloud project ID. The Agent Platform example job also requires `CLOUD_ML_REGION`, the Agent Platform region, for example `us-east5`.